**Q: I used `message_id` as the primary key for storing assistant messages from the Python Agent SDK, and now I'm getting duplicates. Isn't it supposed to be unique?**

No, `message_id` isn't unique per message. On an `AssistantMessage`, it is the API message ID, and multiple messages from one turn share the same value. That sharing explains your collisions.

The field you want is `uuid`, the unique message identifier within the session transcript. A third field, `session_id`, identifies the session the message belongs to, so you can store it alongside `uuid`:

```python
if isinstance(message, AssistantMessage):
    key = (message.session_id, message.uuid)
```

All three fields have type `str | None` and default to `None`, so allow for a missing value when writing rows.